`genai.Client` is the Google GenAI SDK client used in Python to generate embeddings (lists of numbers representing a text's meaning) on Google Cloud's Vertex AI. The Claude Academy course on Claude with Vertex AI creates it with three arguments: `project`, where `"YOUR_PROJECT_ID"` is a placeholder for the project ID, `location="global"`, and `vertexai=True`.

```python
from google import genai

client = genai.Client(
    project="YOUR_PROJECT_ID",
    location="global",
    vertexai=True
)
```